**LINQ or a loop for printing Claude's reply?**

*After `client.Messages.Create` returns, I only care about the words. Some blocks might be something other than text. What's the pattern in C#?*

Both styles work with the Claude API C# SDK, where `response.Content` is a sequence of content blocks. The LINQ version unwraps each block through `.Value` and keeps only the `TextBlock` instances (it needs `using System.Linq;`):

```csharp
foreach (var text in response.Content.Select(b => b.Value).OfType<TextBlock>())
{
    Console.WriteLine(text.Text);
}
```

The loop version asks each block for its text with `TryPickText` and skips any block that isn't text:

```csharp
foreach (var block in response.Content)
{
    if (!block.TryPickText(out var text)) continue;
    Console.WriteLine(text.Text);
}
```

In either case the string you want is in `.Text`.